Checking the data itself is a separate task from reporting on it in the Claude marketplace plugin Instagram Insights – Automations.app. Validation there covers Instagram Insights exports, the API fields that are authorized, permissions, the freshness of the data and the definitions of metrics. The skill responsible for all five checks is `instagram-insights-data-quality`.